The main setup steps for offering Enterprise Frontier Safeguards (EFS) to a company's own customers are written for Claude Platform, so a company should first check whether its platform has a different starting procedure. EFS for customer traffic is in beta on the Messages API. Two platforms, both limited to Claude Fable 5.2, Claude Fable 5.1 and Claude Fable 5, begin with steps specific to themselves: Claude Models on Google Cloud (Google managed) and Amazon Bedrock (bedrock-runtime).